**Misspelled keys on Windows and Linux: how does Claude Desktop on 3P show them?**

*On our Windows fleet the configuration window is locked, so I take it every key is correct.*

A locked window doesn't prove that. On Windows, even a misspelled value under `HKLM\SOFTWARE\Policies\Claude` counts as machine policy and locks the **Developer → Configure Third-Party Inference…** window of Claude Desktop on third-party (3P). To check properly, choose **Help → Troubleshooting → Generate Diagnostic Report**, click **Export to file**, open `managed-config.txt` in the saved `.zip`, and compare each key's value with the value you set.

Linux (beta) flags the mistake directly: a misspelled key appears in `managed-config.txt` under `Parse errors` as an unrecognized key.